To run an organization resource with admin access while Managed Agents resources in the same Terraform configuration keep a workspace login, create an organization-level Claude API profile with `ant auth login --profile admin --scope org:admin`. Declare a second Anthropic provider block with `alias = "admin"`, `organization_id = var.organization_id` and `profile = "admin"`, leaving out `workspace_id`, which that block isn't allowed to set. Every organization resource and data source then opts in with `provider = anthropic.admin`:

```hcl
resource "anthropic_workspace" "research" {
  provider = anthropic.admin
  name     = "research"
}
```